**Why the chat can show behind a widget in Claude**

A developer who wants the conversation visible behind a widget has nothing to change in the host's layers. Every frame separating the widget from the chat surface is transparent from the start, so what remains is for the widget's document to avoid covering it. This is how Claude displays MCP Apps, which run in a sandboxed iframe. Transparency holds only while the MCP App leaves its own background unpainted.